Priya is building a receiver that should wake an on-call agent when an incident opens. Registering her callback URL with the MCP (Model Context Protocol) server keeps failing, and she can't tell whether the network or her own code is at fault.

The MCP Events extension (SEP-3415, created 2026-10-05, status Final) puts the answer in the error. In its verification handshake, the server POSTs a single-use nonce called a challenge, and the endpoint must echo it in a `2xx` body, `{"challenge":"<nonce>"}`. When this fails, `events/subscribe` returns `CallbackEndpointError`, and `data.reason` gives the category.

A reason of `challenge_failed` means the endpoint was reachable but did not echo the challenge, so Priya should inspect her handler. A reason of `connection_refused`, `timeout` or `tls_error` means the server could not reach the endpoint, which points to connectivity instead.